**Where a Python MCP client imports protocol types from**

A Python client for Model Context Protocol (MCP) servers needs two groups of names. The first group, imported from the `mcp` package, is `Client`, `MCPError` and `StdioServerParameters`. The second group is the protocol's own types, among them `Implementation`, `ImageContent`, `EmbeddedResource`, `TextResourceContents`, `TextContent` and `CallToolResult`. Installing `mcp`, for example with `uv add mcp anthropic python-dotenv`, also installs the package that holds this second group. In the Python MCP SDK (the client tutorial requires 2.4.0 or higher), that package is `mcp_types`:

```python
from mcp_types import CallToolResult, EmbeddedResource, ImageContent, Implementation, TextContent, TextResourceContents
```